**Securing a plugin's connection to a hosted SSE server**

Plain HTTP should never be used when a Claude Code plugin connects to a hosted Model Context Protocol (MCP) server through Server-Sent Events; the URL should always be HTTPS. Where OAuth is on offer, it should take care of authentication, and the required OAuth scopes should be written down. Tokens belong in environment variables, and failed connections deserve graceful handling. Together these are the five SSE best practices in the mcp-integration skill of the plugin-dev plugin.